**Where the `"organization"` export scope is defined**

Among the three data export activities in the Compliance API feed, the value `"organization"` is listed for just one, `org_data_export_started`, alongside `"member_own_data"` and `"unspecified"`. The other two, `org_data_export_completed` and `org_data_export_accessed`, define a shorter set consisting of `"member_own_data"` and `"unspecified"`. All of these are values of the optional, nullable `scope` field in results from `GET /v1/compliance/activities`, so a parser that validates `scope` needs a three-value list for the started activity and a two-value list for the others.